An overnight alert wakes the on-call engineer of a language-learning app: a brand-new Anthropic access event came in, the worker asked for evidence that it was committed to the signed record, and the response was `404`. The worker marked the event as missing.

The worker asked too early. In the Access Transparency transparency log (beta), an inclusion proof shows that an event sits at its position under a checkpoint, which is the signed statement published whenever the log grows. The proof from `GET /inclusion` becomes available only after a checkpoint covering the event's position has been published. Normally that happens very shortly after the event appears.

For a newly served event, the fix is to treat this `404` as a signal to wait, then retry after a short delay.